Finance at a real-estate listings site asks for a monthly picture of how much Claude the company used and what it cost. The developer assigned to the report finds two similarly named interfaces on Claude Platform and isn't sure which one a new integration should target.

The **Usage and Cost Analytics API** tracks an organization's usage and costs. It is in beta and has two endpoints:

- `/v1/organizations/analytics/usage` for usage
- `/v1/organizations/analytics/cost` for costs

The other one, the **Usage and Cost API**, is the legacy API for this data; its usage endpoint is `/v1/organizations/usage_report/messages`. The word "Analytics" in the name separates the two. A Claude Enterprise organization calling the Usage and Cost Analytics API needs a key with the `read:analytics` scope.